Keeping one legal matter's files apart from another's depends on a setting called `Cross-matter context`: unless it is `on`, Claude is told never to read a different matter's files. This applies when matter workspaces are enabled, which is not the default for in-house users, who get practice-level context instead. With workspaces on and nothing active, Claude asks the user to run `/employment-legal:matter-workspace switch <slug>` or say `practice-level`, reads the matter's `matter.md`, and saves outputs under `~/.claude/plugins/config/claude-for-legal/employment-legal/matters/<matter-slug>/`. These rules appear in the termination-review skill of Anthropic's employment-legal plugin.